**I really do need to update a tool's definition during a Claude conversation. Is renaming it the only way to keep preserved thinking intact?**

It depends on whether you use the `inline-tools-2026-09-15` beta. Editing the definition in place is out either way: the Claude API's prefix check requires the conversation before a replayed `thinking` block to be unchanged, and it reports the edit as `tool_schema_changed`.

Without the beta, no append-only form expresses a change under the same name, so a new tool name is the only way to offer the changed text. With `inline-tools-2026-09-15`, you can keep the name and append a `tool_addition` block that carries the new definition. That block needs a model that accepts mid-conversation `role: "system"` messages; Claude Sonnet 5, for example, does not.